**What to store per customer, and which parts you write yourself**

*I'm adapting Anthropic's Python refresh sample for Linked billing. Does it ship with storage, and what goes in a record?*

Storage is yours to supply. The sample for Linked billing (Claude Platform OAuth, a beta) defines this record for each customer connection:

```python
@dataclass
class ConnectionTokens:
    refresh_token: str = field(repr=False)
    access_token: str = field(repr=False)
    expires_at: int
    refresh_expires_at: int
    on_hold: bool = False
    hold_reason: str | None = None
```

`repr=False` keeps both tokens out of the object's repr. `on_hold` is True when the refresh token might have been used, and `hold_reason` is `"lost"` or `"invalid_grant"`. You implement `load_tokens(connection_id)` and `save_tokens(connection_id, tokens)` against your secret store; the stubs raise `NotImplementedError`. The helper `client_assertion()` reads your app's authenticating JWT from the file named by `CLIENT_ASSERTION_FILE`.